To keep a certificate authority (CA) replacement possible on a Claude Enterprise MCP tunnel served by more than one cluster, plan so that the clusters don't use up the tunnel's allowance of two CAs. Installing the tunnel stack with a setup token in each of two clusters would add a CA per cluster and consume both places. The recommended approach is for the clusters to share your own CA, so that room for a replacement remains.